**Claude Opus 5 office output and required formats**

Claude Opus 5 produces well-structured slide decks, and it generates and works with complex spreadsheets that span multiple sheets and contain non-trivial formulas. These office and document tasks are among its improvements over Claude Opus 4.8. When the result has to follow a specific style or template, the developer should include that style or template in the prompt so the model has it to follow.